Structuring a Confidential Information Memorandum (CIM) for a specified company is handled, in Anthropic's Investment Banking plugin, by a skill named `cim-builder`. The plugin's README describes that skill as "Draft Confidential Information Memorandums". A command connects the user to it by telling Claude to load `cim-builder` and lay out the memorandum for the company in question. That command is `/cim`, defined in the GitHub repository anthropics/financial-services.